# Prompts in the Model Context Protocol

An MCP server can give Claude tools to call, and it can also offer saved messages for people to send. Such a saved message is called a prompt. Claude Code and the Claude app both list a server's prompts in a menu, so a person picks the message rather than typing it out.

Consider a company whose MCP server has two tools, `find_available_rooms` and `book_room`. Every few weeks a developer asks Claude to find a room for eight people at 9:00 a.m., to try 10:00 and then 11:00 if nothing is available, and to book the first room found. The date is the only thing that differs between requests, yet anyone retyping the rest might drop a step such as the fallback times. Stored as a prompt, the request reaches Claude complete, with the date filled in.

With the MCP Python SDK, a prompt is a function that returns the message people would otherwise type. Each part that changes gets a parameter, and `@mcp.prompt()` goes on the line above the function. The SDK reads three things from the code:

- The function's name is used as the prompt's name.
- The docstring, the text in triple quotes, is used as the description.
- Each parameter is turned into an argument, an input that a person fills in on each run.

Running a prompt does not book anything directly. When a developer runs it in Claude Code, the server calls the function with the supplied arguments and gets text back. Claude Code places that text in the conversation as though the developer had typed it, and Claude then calls `find_available_rooms` and `book_room` to carry out the request.